A freelance developer lets a coding assistant configure a benchmark that needs his secret credential. He does not want that secret to appear in the record of their conversation.

The τ-bench setup guide for Anthropic's Picking the Right Model workshop tells Claude Code not to ask the user to paste `ANTHROPIC_API_KEY` into chat and not to `echo` or `printf` it to a file, since that leaks the key into the transcript. Claude Code checks programmatically rather than asking whether the key is exported:

```bash
python3 -c "import os; print('set' if os.environ.get('ANTHROPIC_API_KEY') else 'missing')"
```

When the result is `set`, a small Python snippet reads the environment variable and replaces the placeholder in `.env`, never printing the value. When it is `missing`, Claude Code is to copy `.env.example` to `.env`, tell the user to edit that line themselves, and not offer to read the key from any other location.